The error code `runner_pool_restricted` marks a rejected Terraform apply in Claude Tag (beta; Claude Enterprise organizations only). It appears when a Slack channel or workspace stores a restricted runner pool and the apply would replace or erase that pool's `ccpool_` ID in `environment_id`. The failure covers the whole resource: none of its changes are saved, including edits to unrelated settings. No exception exists for a resource's first apply, and applying `settings = {}` fails the same way, since it would clear the ID.